Bugs detected in GitHub Pull Requests can be analyzed and fixed automatically by a skill for Claude Code, according to the marketplace listing of the Sentry plugin on claude.com. The plugin, which adds Sentry error monitoring and debugging to Claude Code, names this pull request skill sentry-code-review.